At a maker of conference-room video bars, support has three tiers, and the top one is staffed by four audio engineers. Their queue has grown, and many of its tickets started at a lower tier before being bumped up. The developer who runs the Claude API ticket router needs a figure that shows whether this amount of bumping is normal.

That figure is the escalation rate, which measures how often tickets have to be escalated to higher tiers of support. A lower rate often indicates more accurate initial routing. The word "often" matters, because the number is a pointer and does not prove a cause. Strive for an escalation rate below 20 percent; best-in-class systems achieve 10 percent or less. The criterion might be useful with or without a large language model, so the developer can compare periods before and after Claude took over.